After a laptop restart interrupted the scored test of a Claude-based meeting summarizer, its developer launched the script again. Some meetings now appear twice for the same repetition, and one row pairs a high score with a summary from a different call.

The fix is to make resume idempotent at the (case, rep) key. A case is one test input, and a rep is one repeated run of it. Idempotent here means that restarting never redoes or duplicates work that is already recorded.

On restart, the eval runner checks which (case, rep) pairs are already written in `results.jsonl` and skips exactly those. A meeting whose first rep finished gets only its missing reps run. Built this way, a Claude app's eval runner never produces a duplicate-rep row whose score and transcript came from different calls.